`client.messages.batches.results` is the Anthropic Python SDK call for iterating over the output of an ended Claude Message Batch. Given a batch ID, it yields entries, each with a `custom_id` and a `result`.

```python
client = anthropic.Anthropic()
batch_id = os.environ["MESSAGE_BATCH_ID"]

for entry in client.messages.batches.results(batch_id):
    result = entry.result
    if result.type == "succeeded" and result.message.stop_reason == "refusal":
        print(entry.custom_id)
```

Code that retries refusals checks the result type first and the message's stop reason second. Entries passing both tests are requests that a safety classifier declined.